When role data for an RBAC (role-based access control) Group is temporarily unavailable, Terraform receives `null` in place of the list of attached RBAC Role IDs. Retry the read to distinguish that case from an empty list. The attribute with this behavior is `role_ids`, a read-only List of String on `anthropic_beta_rbac_group`, one of the data sources in the public beta Anthropic Terraform provider.